`workforce-management.md` is a reference file in the `rest-api` skill of the Zoom plugin, which lives under `partner-built/zoom-plugin` in Anthropic's `knowledge-work-plugins` GitHub repository. The file is an endpoint inventory for the Zoom Workforce Management API: it lists each operation with its HTTP method, path, summary and operation ID. Its methods and paths are generated from the `paths` object of the official Zoom API Hub OpenAPI document, published at:

```
https://developers.zoom.us/api-hub/workforce-management/methods/endpoints.json
```